For a usage chart, the maker of a crossword app wants to count how many solvers reached their Claude account through an email versus an outside login provider. The first idea is to guess from each address's domain.

Signing in with Claude, a Beta Service, reports this in the ID token's `amr` claim, an array with one value that says how the person signed in to Claude:

- `otp` means an emailed sign-in link, a sign-in code, or an organization invite link.
- `fed` means Google, Apple, Microsoft, or single sign-on.

In any other case the claim is absent, so the chart needs a third bucket for unknown. `fed` covers all four of those routes with one value. The count has to happen at sign-in, because an ID token from a refresh has no `amr`.